**Is a freshly shortened context a clean slate for new tools?**

It was not one in Anthropic's test of November 9, 2026. On the Claude Messages API, with Claude Opus 5.5 and Claude Fable 5.2 and `prefix_mismatch_behavior` set to `"error"`, the follow-up request failed with a 400 if it carried an extra tool or a reworded system prompt, while the unedited follow-up went through. The reply being returned came from compaction at a token threshold, and it contained a compaction block with a thinking block after it.